A birdwatching app's research assistant is supposed to read regional sighting pages. In testing, it cannot open a page whose address nobody has mentioned yet, and the developer suspects a bug.

This is how the `web_fetch` tool behaves in Claude Managed Agents (beta): it opens a URL only when that URL has already appeared in the session. If the address is present and the fetch is still refused, there are more places to check. Both `web_fetch` and `web_search` are restricted by their own domain list, so the sighting site has to be permitted there. Both are also subject to the organization's web search and web fetch settings in the Claude Console. Finally, when the session uses a cloud environment with `limited` networking, that environment's allowed hosts restrict the two tools as well.